**Q: In the corrected scraper Claude wrote for the Cookbook memory notebook, how does a worker report a failed request if it isn't touching the shared lists?**

It returns a dict. In the Claude Cookbook memory tool tutorial (May 22, 2025), Claude Sonnet 4.6 (`claude-sonnet-4-6`) wrote a fixed Python `WebScraper` whose worker method, `fetch_url()`, modifies no shared state. A success returns `url`, `status` and `content_length`. A caught `requests.exceptions.RequestException` returns `url` and `error`.

```python
def fetch_url(self, url: str) -> Dict[str, Any]:
    try:
        response = requests.get(url, timeout=5)
        response.raise_for_status()
        return {
            "url": url,
            "status": response.status_code,
            "content_length": len(response.content),
        }
    except requests.exceptions.RequestException as e:
        return {"url": url, "error": str(e)}
```

The coordinating method `scrape_urls()` then checks `"error" in result` to separate failed URLs from successful results.